**Before I remove an MCP tunnel install, I only need the CA fingerprint of the one that's leaving, right? The stopped ones shouldn't matter.**

They do matter. Before removing one install of a Claude Enterprise MCP tunnel stack, print and record the certificate authority (CA) fingerprint of every install of that tunnel. Stopped installs count, and so do installs that share a cluster or a host.

Target each one individually. On Helm, use that install's own name and cluster context. On Docker Compose, work from its own deployment directory.

The full record shows which installs share a CA. You need it later, when deciding what an Owner may revoke: a CA recorded for a remaining install has to stay, because revoking it makes requests on that install fail immediately.